At a design agency with no single sign-on, Carmen gives contractors tighter Claude Desktop settings than staff get. She is tired of handling every new joiner and would like newcomers to be let in without her approval.

Her agency uses the Enterprise Admin Console, which hosts its Claude Desktop 3P configuration (Claude Desktop pointed at the agency's own inference provider). Without single sign-on, she can turn on **Member invites** under **Organization settings > Organization and access**. Skipping approval is the dangerous part. Because Carmen restricts contractors with permission policies, she must not set **New member approval** to **Approve automatically**. With that value, a restricted contractor could leave the Claude organization, join it again in no group, and receive the organization-wide settings instead of the restricted ones.